An enum member, union variant or field that a given version of the Anthropic SDK for Go doesn't recognize should not make its code fail, and code that does fail on one is an Important review finding. Tampering with a caller-built request is ranked the same way, whether the code validates, reorders, defaults or drops part of it. So is repeating on the client a validation that the API already performs. These points are set out in `REVIEW.md` in the anthropics/anthropic-sdk-go repository.